"Who said yes to this?" asks the operations lead at a film production company. An editor's ask for more Claude budget shows as granted in their tracker, but neither admin remembers approving it, and the developer suspects a sync bug.

The tracker may be right. In the Spend Limits API for Claude Enterprise organizations, a spend limit increase request has the status `approved` when it was resolved with approval in any of three ways: an admin approved it explicitly, another admin action raised the member's spend limit, or Anthropic support raised a spend limit on the organization's behalf.

The status alone therefore does not prove that someone approved that particular request by hand. The tracker's label should read something like "resolved with approval" instead of "approved by an admin." The status is terminal, and `spend_summary` on an `approved` request is `null`.